**Worked example: building a device dashboard through the JupiterOne connector**

Suppose an analyst has added the JupiterOne connector from the Claude marketplace and wants a dashboard about devices, one of the kinds of asset that JupiterOne maps into its graph. The analyst writes requests in natural language. This example pairs each request with the connector tool whose name matches it.

The analyst begins with "Test my JupiterOne connection and list the accounts." Those two requests correspond to `test-connection` and `list-accounts`.

Next comes "Which entity types are there?" Exploring entity types is the job of `list-entity-types`. A follow-up question about devices in the asset inventory calls for a J1QL query, the kind of query run against that inventory, and `execute-j1ql-query` runs it. To see current alerts alongside the results, the analyst asks for them, and `get-active-alerts` retrieves the active ones.

Before building anything, the analyst asks which dashboards already exist. The matching tools are `get-dashboards` and `get-dashboard-details`.

From there the work can branch:

- A new dashboard uses `create-dashboard`.
- A widget for a dashboard uses `create-dashboard-widget`.
- A change to a dashboard uses `update-dashboard`.

These three, with the two `get-` tools above, are the connector's five dashboard tools. The example did not call for `get-raw-data-download-url`, which the connector also includes. Like `test-connection` and `list-accounts`, it sits outside the query, alert, rule, dashboard and integration groups.